Actions taken by Medallion's systems undergo their own auditing and validation, and those systems act on payer policies. As a result, policy answers given in Slack are checked again further downstream, after the conversation. Medallion automates provider credentialing, licensing, and payer enrollment, and the answers in question come from Claude Tag (beta), as Anthropic described on September 14, 2026.